A key in `installed_plugins.json` that isn't a valid plugin id doesn't stop Claude Code from loading the rest of the file. Because no version could use a record under such a key, Claude Code removes it from the list and keeps a copy in `installed_plugins.set-aside.<date>.<hash>.json`. Running `claude plugin list` then shows the copy's path with this note: `install records under names that no version of Claude Code can use were removed from installed_plugins.json`.